**A stand-in runner pod for testing egress**

Testing what a Claude Code self-hosted runner pod can reach calls for a pod built like one that doesn't run the runner. Copy the runner's pod template, set `command: ["sleep", "3600"]`, and omit its arguments, probes, secret and init container. Where direct API access was opened, add the `direct-api` label. Once it runs, fill in `NODE` in the script with its node's addresses and an open port, and execute:

```bash
kubectl -n claude-runners exec -i egress-check -- bash -s < egress-check.sh
```

The pod is named `egress-check`, and this is the under-the-rule run of the egress check script for the self-hosted Agent Proxy, a public beta feature.